**Fixing a wrong domain or ID after Claude Enterprise MCP tunnel setup**

*Well, this is embarrassing. I ran setup for our Claude Enterprise MCP tunnel and only noticed afterward that it had saved the wrong domain. A teammate thinks an ID might be off too. Is that permanent?*

It isn't permanent. When setup for an MCP tunnel in Claude Enterprise stores a wrong domain or a wrong ID, you can correct the stored value, so both your mistake and the one your teammate suspects are fixable. The steps are on the "Wrong domain or ID" page at https://platform.claude.com/docs/en/agents-and-tools/mcp-tunnels/claude-enterprise/correct-a-domain-or-id.

If you aren't sure that a bad value is what's causing your problem, the troubleshooting page at https://platform.claude.com/docs/en/agents-and-tools/mcp-tunnels/claude-enterprise/troubleshooting matches a symptom or an error to its fix.